Client-side describes where the Claude API text editor tool runs: in the developer's environment. Claude's share of the work is to pick a command, one of `view`, `str_replace`, `create` or `insert`, and send it as a tool use request. Execution is the share of the developer's code, which reads the request, carries out the command on the file or directory and returns the results so that the conversation can continue.